The declined attempt in server-side fallback takes time that the caller sees. Server-side fallback is the beta Claude Messages API feature that runs a refused request again on another model inside the same call. When the first model refuses before producing any output, the time to first byte, meaning the wait until the response starts to arrive, includes that declined attempt.